A university IT specialist is planning a bot for lecture meetings on Zoom. She wants to know which meetings need the bot to sign in as a Zoom user and which it can simply join.

Signing in as a user means supplying a ZAK token (Zoom Access Key), a short-lived credential from the Zoom REST API. The bot authentication reference in the Zoom plugin, in Anthropic's knowledge-work-plugins repository, lists three cases that require one:

1. The meeting has "Only Authenticated Users Can Join" enabled.
2. The bot starts a meeting as the host while the host is not present. Here it must be the host's ZAK.
3. The bot's profile picture is being changed to match a user.

A regular meeting join needs no ZAK token, though it still needs the JWT signature that every Meeting SDK join requires.